A Claude Code plugin can finish installing and still be switched off because its author chose that starting state. To activate it, run `claude plugin enable <name>` from your shell, replacing `<name>` with the plugin's name, or use the **Installed** tab of the `/plugin` panel during a session. Until you take one of those steps it remains off. Authors produce this start-disabled behavior with the `defaultEnabled` field.